An online bookstore keeps a file listing the repositories Claude may write to and pushes it from a deploy script. After each deploy, a repository that an admin added by hand in claude.ai disappears.

The script uses Update Bundle Repositories, part of the Claude Tag API (in beta and limited to Claude Enterprise organizations). This request takes a Claude Tag Bundle's write access list (`repositories`), its read-only list (`read_only_repositories`), or both. It removes every entry left out of a list that you send, including one added in claude.ai. The admin's repository is missing from the file, so each deploy drops it.

The fix has three steps. Call Get Bundle Repositories for the current list, merge the entries to keep into the file's copy, and send the merged list.